Porting a web or desktop agent from the Claude API to AWS needs no model change on one offering, provided the agent does not use a Mythos model. With the beta browser and computer use SDK toolsets for Python and TypeScript, Haiku 5.5, Sonnet 5, 5.5 and 5.6, Opus 4.8, 5, 5.5 and 5.6, and Fable 5, 5.1 and 5.2 all stay listed there. Only Claude Mythos 5, 5.1 and 5.2 drop out. That 11-model offering is Claude Platform on AWS.